# Claude Tag FAQ: where Claude reads, searches, and remembers

Claude Tag is Claude working inside Slack channels. These answers cover how far it reaches.

**Can Claude find a message in a channel it hasn't joined?**
It can if the channel is public. Workspace search matches keywords across public channels regardless of membership, as it does for any Slack user. The search isn't available in channels that include guests, and an admin can limit it to channels Claude is in.

**Does finding a message mean Claude can work in that channel?**
No. Finding is broader than acting. Claude works in channels it has been added to, so use `/invite @Claude` to have it participate directly.

**Does Claude always read new messages in a channel it belongs to?**
Not always. In a channel that is set to **Respond automatically** and isn't attached to on-call, Claude may stop reading new messages once it hasn't posted for a while. Threads it is already part of are the exception. An `@Claude` mention gets its attention again.

**Will something saved in a private channel show up in workspace notes?**
No. Workspace notes, such as organization-wide conventions, are saved from public channels and read in every channel in the workspace. A private channel can read them but not extend them, and anything Claude saves there goes into that channel's own notes.

**Which level holds what?**
Identity and access are set at the scope, which contains channels. Each channel keeps its memory, alongside the workspace notes shared from public channels. Each thread holds its own work in progress.

**Where do one-to-one DMs fit?**
They sit outside every scope and run on your own account. An Owner can disable DMs across the whole organization.